`inference_geo="us"` in a Python Messages call on Claude Platform on AWS keeps that request's inference within US data centers, at a 1.1x pricing multiplier:

```python
from anthropic import AnthropicAWS

client = AnthropicAWS()
message = client.messages.create(
    model="claude-opus-5-6",
    max_tokens=1024,
    inference_geo="us",
    messages=[{"role": "user", "content": "Hello!"}],
)
print(message)
```

The example uses Claude Opus 5.6. Claude 4.6 and later models support the parameter, and a request that sends it to an earlier model returns a 400 error.